A logistics company calls Claude through Vertex from Java services run by two offices, one in Chicago and one in Rotterdam. Platform engineer Mei wants the American services on an endpoint spanning several US regions and the Dutch services pointed at Europe, but their shared library sits on version 2.20.0 of the Anthropic Java SDK.

Vertex support in the Java SDK grew in two steps. Version 2.21.0, released 2026-04-07, added support for the Vertex US multi-region endpoint. Version 2.24.0 followed on 2026-04-09 with the Vertex EU region. Stopping at 2.21.0 would serve only the Chicago office, so Mei should set the shared library to 2.24.0 or later.

Version 2.21.0 also added API support for the claude-mythos-preview model, making it the minimum SDK version for Java projects that want built-in support for that model.